# Worked example: Priya moves from claude.ai to Claude Desktop on 3P

Priya's company is leaving Claude Enterprise for Claude Desktop on 3P, where the desktop app uses the company's own inference provider. Her admins have already turned on import.

**Beforehand, in claude.ai.** She downloads the Word, Excel, PowerPoint, and PDF files Claude made and exports artifacts she needs in another format. Uploads don't come over, so she collects the originals. She asks Claude to write out her memories and saves that text locally with her Instructions for Claude (Instructions in the newer Settings layout). She downloads her skills from Customize > Skills and lists her connectors.

**Move day, in Claude Desktop.**

1. After signing in, she opens Settings > Import & export and clicks "Import…".
2. She clicks "Sign in to claude.ai…", picks her work organization in the browser, and clicks "Authorize."
3. Back in the app, she clicks "Fetch export," then "Continue."
4. In the Cowork & Code step, she chooses how far back to include local sessions. Skipping is allowed.
5. She clicks "Import" in the Review step.
6. A Duplicates step appears, so she picks "Merge into existing" or "Keep separate" per project.

**Afterward.** Priya accepts each project's instructions after reviewing them, adds her files back, and re-adds a project folder she wants in Chat. General memories go into Global instructions (Settings > Cowork, then "Edit"), which every session includes. Project-specific ones go into that project's instructions, which apply to all its sessions. She reconnects her connectors.

Her first message in an imported chat triggers a confirmation, and she clicks "Trust and resume." The company's provider answers, not claude.ai. On the cutoff date, the last day of claude.ai access, she imports again for newer chats, without duplicates.